**Which event marks a new self-hosted runner pool for Claude Code?**

That is `claude_code_runner_pool_created`, one of the activity types returned by the Compliance API's `GET /v1/compliance/activities`. It records that a self-hosted runner pool for Claude Code was created and describes the pool with two string fields: `display_name`, the display name the pool was created with, and `runner_pool_id`, the pool's ID. A trimmed example with a sample name:

```json
{
  "type": "claude_code_runner_pool_created",
  "display_name": "Build pool",
  "runner_pool_id": "ccpool_01HX..."
}
```

The activity also includes an `actor` and an optional `created_at`.